**When the default algorithm causes a failed login**

Suppose a publisher has put the correct key on their domain, runs the DNS or HTTP login with no algorithm option, and the MCP Registry (in preview) refuses it. If the domain's proof record, `v=MCPv1; k=...; p=...`, declares `ecdsap384` after `k=`, the default is a cause: `mcp-publisher` uses `ed25519` unless told otherwise, and Ed25519 against an `ecdsap384` record never verifies. The correction is to run the login again with the `--algorithm` flag set to `ecdsap384`, the value that the record declares.